Two or three engineers, drawn from different teams, is the suggested ownership group for the plugins an organization shares as it adopts an AI-native software development lifecycle. Their job is approving what goes in and keeping it up to date. The minimum arrangement is a single person with authority over both settings and plugins, and installation for all users can be handled by managed settings. Anthropic makes these suggestions in "The path to an AI-native SDLC".